# Five mistakes to avoid when wiring up Claude API compaction

Compaction replaces older conversation turns with a summary. The Claude API has two beta variants: on demand (your application requests the summary) and at a token threshold (the API compacts when input tokens reach a trigger that you set with one parameter).

**1. Sharing one beta header between the variants.** Each variant has its own. `compact-2026-09-04` is for compaction on demand, where it accompanies the top-level `compaction` parameter.

**2. Applying the wrong rule for what goes back.** With compaction on demand, you put the returned block first in `messages`, replacing the messages that it summarizes. With threshold compaction, you append the response as you always do, and the API discards whatever preceded the block.

**3. Pairing on-demand compaction with message threads.** That combination is unavailable.

**4. Expecting threshold compaction to work in the background.** It executes within the very request that reaches the trigger, so it has no background mode.

**5. Reinserting turns with their thinking intact.** Under threshold compaction you can pause after the summary and put recent turns back. On models with preserved thinking, those turns do not keep their thinking. Either remove the thinking from them before reinserting, or have the API remove it with this setting:

```
prefix_mismatch_behavior: "drop_block"
```

**A related trap: treating a custom prompt as an add-on.** Compaction on demand accepts your own summarization prompt, which is the fix when the default summary omits something that a later turn depends on. Your prompt takes the default's place entirely, so a prompt that says only "also keep order numbers" is the whole instruction rather than a supplement to the default one.